Kenji looks after Slack for a hotel group. A Claude setting in one channel traces back to that channel's entry under another Slack workspace, and he needs identifiers that tell him which workspace and channel are meant.

He is reading the `anthropic_beta_claude_tag_slack_channel` data source of the Anthropic Terraform provider (public beta), which describes a Slack channel set up for Claude Tag. Its `sources` block names the settings level that each value comes from, and one level is `slack_grid_channel`. That level holds a read-only `slack` block, for example `sources.guest_policy.slack_grid_channel.slack`, containing Slack's own identifiers for the channel under that other workspace.

The block has two strings. `channel_id` is Slack's identifier for the channel and starts with `C` or `G`, such as `C0456EFGH`. `workspace_id` is Slack's identifier for the workspace the channel is in and starts with `T`, such as `T0123ABCD`. The `slack_channel` level differs, since it carries an identifier starting with `slch_`.